**MCP tunnel (Claude Platform).** This research-preview feature joins a workspace to Model Context Protocol (MCP) servers that sit inside your own private network. Once the tunnel is in place, both Claude Managed Agents and the Messages API can call those servers. The connection belongs to a workspace on Claude Platform, and it does not extend to claude.ai, which needs its own tunnel in Claude Enterprise.